Picking a key for Sealed Safety Data, the stored record of prompts, responses, and model reasoning from Claude, comes down to an Anthropic-managed key or the customer's own. An organization on the default Anthropic managed option can have either, with Enterprise Data Controls covering the key. Both are also possible on the beta Zero Data Retention option that writes to the customer's bucket, where the customer's key is marked as recommended. That option is Enterprise Frontier Safeguards (EFS).